**Q: If I correct WisdomAI in one Claude conversation, does that fix just stay buried in that chat?**

No, according to the WisdomAI plugin's Claude marketplace listing, which describes the opposite outcome. It says WisdomAI proactively identifies where it lacked sufficient context and routes proposed changes through expert review and versioning. The result, in the listing's words, is that "Corrections become governed organizational knowledge rather than one-time fixes buried in individual conversations." The review step matters to that claim: the listing speaks of proposed changes, and those proposals go through expert review and versioning on the way to becoming knowledge for the organization.